**Q: Our app uses the TypeScript Agent SDK and approves some tool calls in code, with nobody being asked. Can we make the `tool_decision` event reflect that?**

Yes. Set `decisionClassification` on the `PermissionResult` that your `canUseTool` permission callback returns. The field chooses the `source` value that the `tool_decision` event reports for that result, and it exists on both the allow and deny forms. It accepts four strings: `"user_temporary"`, `"user_permanent"`, `"user_reject"` and `"config"`. For a decision your app makes without prompting the user, use `"config"`:

```typescript
return {
  behavior: "allow",
  updatedInput: input,
  decisionClassification: "config"
};
```

Check your installed version first, because the `"config"` value requires Agent SDK v0.3.336 or later.